**Q: Quick check on Claude Managed Agents: does going self-hosted change how session data is kept, or is it the same everywhere?**

Mostly the same, with one narrow exception. Claude Managed Agents (currently in beta) is not eligible for zero data retention (ZDR). A session is a stateful resource, and its transcript stays stored until you delete it yourself. The single exception to the ZDR rule is self-hosted Managed Agents under Legacy ZDR. Both parts of that condition matter: the deployment has to be self-hosted, and the arrangement has to be Legacy ZDR. Outside that case, plan on transcripts persisting, and delete the ones you no longer want to keep.